Thirty-pixel (30px) rounded corners apply, per the Zoom plugin's guide, to all but one of the six shapes available for participant video in Zoom's Layers API; the exception is `"standard"`, which shows full uncropped video with squared corners. Version requirements differ. AI background removal with `"person"` is marked v5.9.3+, the rounded `"rectangle"` v5.11.0+, and `"standard"`, `"circle"`, `"square"` and `"verticalRectangle"` v5.11.3+. These shapes are called cutouts, and an app picks one through the `cutout` field of the Zoom Apps SDK's `drawParticipant` method.